Every time a writer pauses, a screenwriting app measures the draft's length in tokens. The developer wants to know how often that call may run, asks Claude's Rate Limits API with `group_type="token_count"`, and gets back an empty `data` list that looks like a credentials bug.

The empty result is expected. The `group_type` filter on the organization and workspace list endpoints has six valid values: `model_group`, `batch`, `web_search`, `token_count`, `files`, and `skills`. The last three are accepted but return nothing, because neither list endpoint reports limits for the Token Counting API, the Files API, or the Skills API. The app therefore can't learn its token counting limit from these Admin API endpoints, and its code shouldn't read the empty list as permission for unlimited calls.